**I'm new to this. My team uses Claude Managed Agents on Amazon Bedrock. What can I manage with the Anthropic Terraform provider, and what is the "workspace" supposed to be there?**

Bedrock has its own resource types, each with `bedrock` in the name. You can use these three resources and their data sources:

* `anthropic_beta_bedrock_agent`
* `anthropic_beta_bedrock_memory_store`
* `anthropic_beta_bedrock_memory`

They cover agents, memory stores, and individual memories. The `beta_` part of each name means that the type calls a beta API.

As for the workspace, the provider block's `workspace_id` argument means something specific on this platform: it names an Amazon Bedrock project.